Approval rules are system prompt lines that say which steps Claude Fable 5.2 must get signed off. They should be specific about the actions you want double-checked. Anthropic tested a rule that listed "sending messages to people outside this conversation" among the steps needing approval, using simulated tasks where nobody was present to approve. Under that rule, Claude Fable 5.2 held back about half of its routine requests to colleagues and other teams.